**Q: Claude Opus 5.6 and Claude Sonnet 5.6 launched off by default on Enterprise. I took that to mean nothing would change for our organization unless an owner did something. Correct?**

No, because Anthropic's announcement of the two models included a scheduled change. It stated: "On January 5, Enterprise access and defaults update based on your current settings, unless an owner opts out first." The update was therefore set to follow the settings that an organization already had. Avoiding it required an action, namely an owner opting out, and the opt-out had to come first. Separately, the announcement said that an owner could turn on Claude Opus 5.6 and Claude Sonnet 5.6 in Organization settings > Models.